The eval health checklist sorts its checks into five groups, each with a single question about an evaluation suite for a Claude API application.

- **Task design:** are the cases right?
- **Harness design:** is the scaffolding right?
- **Metrics hygiene:** are cost and latency measured correctly?
- **Grader design:** is the scoring right?
- **Can it detect the change you're after:** is there enough signal for the decision?